**Q: Is 128K output a hard ceiling for every Claude request, or only for one kind of call?**

That number is the synchronous Messages API limit, and it applies to Claude Fable 5.2, Claude Opus 5.6, Claude Sonnet 5.6 and Claude Haiku 5.5. The Message Batches API offers up to 300k output tokens through a beta header:

```
output-300k-2026-03-24
```

The supported models are Claude Haiku 5.5; Claude Sonnet 4.6, Sonnet 5 and Sonnet 5.5; and Claude Opus 4.6, Opus 4.7, Opus 4.8, Opus 5 and Opus 5.5. Of the four latest models, only Claude Haiku 5.5 is on that list. Reaching 300k takes all three pieces together: a batch request, the beta header and a listed model.